**Actions available in Claude's computer use**

Computer use, the form of tool use in which Claude makes requests to control a computer interface, gives Claude a set of actions to ask for once it is enabled. They include:

- Mouse movements and clicks
- Keyboard input and key combinations
- Taking screenshots
- Scrolling and other interface interactions

Claude requests each action, and the developer's infrastructure performs it.